**Outsiders can see an identity provider's name on the Claude sign-in page**

Anyone who knows a company's domain, account or not, may see the names of its identity providers on Claude's sign-in page once users at that domain have two or more to choose from. Users need to recognize these names and tell them apart. A name is set when a parent organization admin selects "Add identity provider" on the **Identity providers** tab, and it can be edited afterward by opening the identity provider's page and selecting the pencil icon beside it. This belongs to the multiple identity providers beta for parent organizations enrolled in centralized management (Enterprise plans and Claude Platform).